Every speed experiment on a city's building-permit assistant triggers the full, billed quality suite, even tiny ones, and the developer wants to spend less on testing.

For a Claude API workload, the rule is to pick the cheapest of four routes that can see the change:

- **The whole eval** (the task set that scores answers), for anything that changes what the model sees or writes across a task.
- **One request shape with a timing probe**, for caching, a shorter prompt or a per-call setting.
- **The logs**, for changes that act on the shape of traffic.
- **A count on recorded runs**, for a limit.

Adding prompt caching to the long zoning instructions can therefore be timed on one request shape. A timing says nothing about quality, though, so that change still meets the eval before it is called a win.